**Migration note: moving an `mcp_toolset` out of `tools` (Python SDK, Claude Messages API beta)**

An application used to rewrite its `tools` array whenever a user enabled a calendar integration. Since `tools` leads the cached prompt prefix, each rewrite invalidated the prompt cache for the conversation. The new version leaves `tools` alone and delivers the MCP connector toolset in a system message placed after the user turn.

```python
calendar_toolset = {"type": "mcp_toolset", "mcp_server_name": "calendar"}

response = client.beta.messages.create(
    model="claude-opus-5-6",
    max_tokens=1024,
    betas=["inline-tools-2026-09-15", "mcp-client-2026-09-15"],
    mcp_servers=[
        {
            "type": "url",
            "url": "https://mcp.example.com/calendar",
            "name": "calendar",
            "authorization_token": "YOUR_TOKEN",
        },
    ],
    tools=existing_tools,  # still holds get_weather
    messages=[
        {"role": "user", "content": "Am I free tomorrow morning?"},
        {
            "role": "system",
            "content": [
                {
                    "type": "tool_addition",
                    "tool": {"type": "tool_definition", "definition": calendar_toolset},
                },
            ],
        },
    ],
)
```

**What carries over.** The `calendar_toolset` dictionary needs no translation. The object accepted inside `tool_addition` is the one you would place in `tools`, and any `default_config` or `configs` settings move with it.

**What stays put.** The `url` and `authorization_token` remain in `mcp_servers`. The block in the system message names the server and nothing more. Existing tools such as `get_weather` also remain in `tools`.

**What changes downstream.** The old display code printed the first content block. That no longer yields the answer, because the response begins with an `mcp_tool_listing` block for every server whose tool list was fetched. Iterate over `response.content`, read `block.type`, and print `block.text` only for `text` blocks. A listing exposes `block.mcp_server_name` and `block.tools` if you want to show them.

`mcp-client-2026-11-21` can replace `mcp-client-2026-09-15`. Send one of them only, after checking platform support.